**Why each Auto mode gateway test needs a fresh session**

Repeating a test of the provider's Auto mode review inside the same Claude Desktop session isn't reliable, because a session logs each kind of line just once. Open a new session per test. Bear in mind too that only streamed responses are covered. In the diagnostic report, first look for `requested`, which shows that the review was asked for, and treat the later entries as the outcome. Every entry's `data` has a `state` and a `switch`, with a `reason` on some, and the `event` name is `cli_api_auto_mode_server_check`.